Dev's Python MCP server has one tool that replaces text in a document and another that reads it. The editing tool reports success, but he isn't convinced the text really changed.

Chaining operations in the MCP Inspector settles the question. The inspector is the browser-based tester in the Python MCP SDK, started with `mcp dev mcp_server.py`. Using the example tools from the Claude Academy course "Building with the Claude API", he runs `edit_document` to replace some text, then immediately runs `read_doc_contents` on the same document ID, such as "deposition.md". The returned content confirms whether the change was applied correctly. Each run uses "Execute Tool" in version 2, the version `mcp dev` now starts, or "Run Tool" in version 1. Version 2 needs Node.js 22.19 or later.